Getting a coding helper on `claude-opus-5-6` into a first Claude Managed Agents session takes two awaited calls in TypeScript. Model, prompt and tools belong to the agent, so they go to `client.beta.agents.create()`. The link to that agent, the environment ID, the title and the create-only `async_tools` setting (which changes how the client answers tool calls) describe the session, so they go to `client.beta.sessions.create()`. Below, `tools` is an array of tool definitions prepared earlier.

```ts
const agent = await client.beta.agents.create({
  name: "Coding Assistant",
  model: "claude-opus-5-6",
  system: "You are a helpful coding agent.",
  tools,
});
const session = await client.beta.sessions.create({
  agent: agent.id, // latest version
  environment_id: environmentId,
  async_tools: { type: "enabled" },
  title: "Hello World Session",
});
```